Suppose a team changes only the model ID in its computer use agent, from Claude Fable 5.1 to `claude-fable-5-2`, and every call on the Claude API now comes back as a 400 `invalid_request_error`. The request still declares the older `computer_20251124` tool, which Claude Fable 5.1 allowed under the `computer-use-2025-11-24` beta header. Outside Amazon Bedrock, neither Claude Fable 5.2 nor Claude Mythos 5.2 accepts that tool. The fix is to migrate to the toolset that both models support, and that Claude Fable 5.1 accepts too: `computer_toolset_20260801`.